A Grep or Glob search can end early without running out of time, and version 0.3.354 of the Claude Agent SDK for TypeScript changed how the tool output reports this. An interrupted search began to set `timedOut` to true. For a search that was cut short because a new message arrived, the release added a separate field to Grep and Glob output, named `stoppedByMessage`.